**Q: I'm pretty new to OAuth apps and webhooks. Is there an assisted way to get the Linear Managed Agents quickstart running, so I don't do the steps in the wrong order?**

There is a guided setup. From a checkout of anthropics/claude-quickstarts, run:

```bash
cd managed-agents/linear
bun install
claude "walk me through setting this up"
```

The last command has Claude read the project's `skill.md` file and drive the rest of the setup for the Linear × Claude Managed Agents quickstart. Claude walks you through the Linear OAuth app, the agent and webhook, the env vars, and `bun run dev`, in the order that works. You still need the prerequisites in place, including Bun, the `ant` CLI 2.0 or later, and admin rights on a Linear workspace.